After a project wraps up, a consultant wants to cut off the clients he invited by email to a Claude artifact. He sets Who has access to "Only you" and assumes that the clients are locked out.

The result depends on his Claude plan. On Team and Enterprise plans, changing who can open the artifact to "Only you" takes access away from everyone invited from outside the organization, and their invitations are removed. On Pro, Max, and Ultra plans, the people he invited keep their access after the same change.

The consultant is on Max, so his clients can still open the artifact. He can remove each one in the artifact's "Share" menu, which ends that person's access right away. Deleting the artifact also works, since everyone invited loses access when it's deleted. Email invitations are in beta.